A school-timetabling product still runs on Claude Opus 4.5, and its lead developer must plan next year's engineering work. Her current method for guessing how long the model will remain available is watching social media for rumors.

Anthropic publishes this information directly. The Model deprecations page, at https://platform.claude.com/docs/en/about-claude/model-deprecations, gives the lifecycle status and retirement commitments for every Claude model. She can check Claude Opus 4.5 there, then check the model she might move to.

A retirement commitment for a current model takes the form of an earliest date. Claude Opus 5.6, for instance, retires not sooner than December 21, 2027, and Claude Haiku 5.5 not sooner than October 7, 2027. A retired model may still be available on other cloud platforms, and the same page has more on that. Anthropic's Migration guides cover the move to a newer model.